**Form posts, clicks and page requests need the same rules**

A submitted form, a clicked link, a redirect, or a request a page fires on its own is visible to your driver alone. With the beta browser toolset in the TypeScript or Python SDK, intercept such requests in the driver and reuse `isAllowed`, the test behind your URL policy. You own that policy's production readiness, including attacker-chosen hostnames and URLs in page content. A Playwright hook like this one doesn't see redirect hops, WebSocket handshakes or service-worker requests.

```typescript
await context.route("**/*", (route) =>
  isAllowed(route.request().url()) ? route.continue() : route.abort("blockedbyclient")
);
```